Some material calls for animation: an explainer, a chart or a walkthrough of a product. On Team and Enterprise plans, Claude has a named kind of artifact, currently in beta, that is the best fit for these animated pieces. Of the kinds Claude has for common work, the one to request here is Claude Motion.